`https://api.anthropic.com/v1/organizations/federation_rules` is the URL that a curl call posts to when it creates a federation rule with the Claude API's beta Create Federation Rule endpoint. The call sends three headers:

```bash
curl https://api.anthropic.com/v1/organizations/federation_rules \
    -H 'Content-Type: application/json' \
    -H 'anthropic-version: 2026-10-21' \
    -H "Authorization: Bearer <token>" \
    -d '{
          "issuer_id": "fdis_01SDCCSbTxrXDpWc1phhtcfK",
          "match": {"claims": {"repository_owner_id": "987654321"}},
          "name": "prod-deploy-pipeline",
          "oauth_scope": "workspace:developer",
          "target": {
            "service_account_id": "svac_01SDCCSbTxrXDpWc1phhtcfK",
            "type": "service_account"
          },
          "workspace_id": "wrkspc_01AbCdEfGhJkLmNpQrStUvWx"
        }'
```

In place of `<token>` goes an OAuth access token that has the `org:admin` scope. Admin API keys are not accepted here.